`KeyError: 'token'` shows up in the logs of an astronomy-club newsletter generator. The Python code had seen `stop_reason` equal to `max_tokens` and reached straight for the value needed to continue.

The stop reason alone doesn't promise a token in Resumable Messages, the Claude API beta for resuming paused turns. A response can stop with `max_tokens`, `server_timeout` or `pause_turn` and still have no `available` token. In that case `stop_details.resumption` has some other type, `unavailable` for example.

The fix is to reverse the order of the checks. The code first tests whether `stop_details.resumption.type` is `available` and reads `token` only then. Otherwise, those three stop reasons go to a separate path for responses that have no token. A response that stops with `model_context_window_exceeded` is handled on that no-token path as well.